**Product spec: the reasoning panel in a Claude chat interface**

*Purpose.* The Claude API's thinking feature lets Claude reason before answering and lets the developer choose how much of that reasoning to see. This panel shows users the thinking text that our app receives while streaming.

*Label.* Title the panel "Reasoning summary." Avoid wording like "Claude's exact thoughts," which would be inaccurate. The text in a thinking block is written by a different model, working from Claude's full thinking and keeping its key ideas.

*No "show raw" button.* None of the `display` values returns the raw thinking, so the interface can't offer it. That rare need goes through Anthropic sales (sales@anthropic.com).

*Empty state.* Hide the panel on turns that have no thinking, and show no error. We use the `adaptive` thinking type, under which Claude determines for each request whether thinking happens. One chat may therefore alternate between turns with thinking and turns without. How often the panel appears will vary: with Claude Fable 5.2 at `high` effort and higher, expect thinking ahead of almost every reply, though "almost" still leaves room for the empty state.

*Settings menu.* Keep `adaptive` out of the effort dropdown. It is a thinking type, and effort levels are a separate choice.

*Fast-start toggle.* When a user turns this on, requests set `display` to `"omitted"`. No thinking text then precedes the streamed answer, so the first words can arrive earlier. The tooltip may say "starts sooner" but must not say "cheaper," because we pay for the full thinking either way.